Claude Duet, Anthropic's agent that browses the web and acts for a user from a cloud browser, was raised with site owners ahead of its release. Before launch, Anthropic contacted several large websites and gave them the option to prevent Claude Duet from visiting their sites. According to Anthropic, some of those websites chose to do so.